`rep` is the optional repetition number on a `RepResult`, the record of one run of a variant on a test case in hillclimb state schema v2 (claude-api skill). Counting starts at 0. When an adapter writing `state.json` omits the field, the value defaults to the entry's index in the `RepResult[]` array.

```ts
rep?: number   // 0-based; default = array index
```

The third entry in a variant's array is therefore rep 2 unless the adapter sets another number on it.